A former teammate who returns to a Claude Team or Enterprise organization can have their account history preserved, provided they are added back under the same email address they had before removal. The process for bringing them back is identical to the one for a brand-new member, such as an invitation sent by an Admin or above from Organization settings > Members using "Add member."